Moving Claude data between devices in Claude Desktop on 3P (third-party deployments) uses a zip file that is sensitive data, since any passwords or API keys in its contents travel with it. Those contents may include local MCP server commands, uploaded plugins, saved skills, scheduled tasks, memory, sessions, projects with their files, non-live artifacts, and some app preferences. Users can create the zip when the `exportEnabled` attribute of `claudeAiImport` is true and import is also turned on through `enabled`. The attribute is a boolean that defaults to false, and the `/export` command falls outside its control.